**Cleaning up old thinking configuration before a migration**

Before pointing existing Claude API code at Sonnet 5+, Opus 4.7+, Fable / Mythos 5/5.1/5.2 or Claude Haiku 5.5, search it for any fixed token allowance for thinking. Those models work with adaptive thinking and return a 400 when such an allowance is sent. On the Fable, Mythos, Opus and Sonnet versions listed, the parameter has been removed. The string to search for is `budget_tokens`, and the replacement in TypeScript is shown below:

```typescript
// Rejected with a 400 on these models
thinking: { type: "enabled", budget_tokens: 2048 },

// Use instead
thinking: { type: "adaptive" },
```